**Choosing the right content class for a Claude API message in C# v13**

Which class holds a message's content depends on the role and on beta use in the C# `Anthropic` SDK v13 (API version `2026-10-21`).

| Case | v13 class |
| --- | --- |
| v12 `MessageParamContent` | `MessageContentParam` |
| v12 `BetaMessageParamContent` | `BetaMessageContentParam` |
| System: string or `TextBlockParam` list | `SystemMessageParamContent` |
| Beta system: string or `SystemMessageContentBlock` list | `BetaSystemMessageParamContent` |

General block lists, meaning `List<ContentBlockParam>` and `List<BetaContentBlockParam>`, have lost their conversion to the system classes. A beta system message may also omit content entirely, so expect `null` when reading `BetaMessageParam.Content`.